**Q: Higher accuracy means the better variant, surely? I'm comparing two versions of a Claude app that detects duplicate bug reports.**

Not necessarily. The variant that wins on overall accuracy may have quietly traded recall for precision or shifted the false-positive rate, and one accuracy or pass-rate figure hides that.

Take 100 cases: 20 real duplicates and 80 non-duplicates. Variant A catches 18 duplicates and wrongly flags 10 others, for 88% accuracy. Variant B catches 12 and wrongly flags 2, for 90%. B "wins", yet its recall (the share of real duplicates caught) fell from 90% to 60%, while its precision (the share of flags that are correct) rose from about 64% to about 86%. Report precision, recall, specificity and false-positive rate separately beside accuracy before choosing between them.